The two rate limit lists in the Claude Admin API expect different inputs from Python code. Asking about one workspace means supplying that workspace's ID to `client.beta.organization.workspaces.rate_limits.list`. Asking about the organization involves no workspace ID, and `client.beta.organization.rate_limits.list` accepts `model` and `group_type` arguments. Code that reads results on API version `2026-10-21` should use `group.type`, since the old `group_type` response field is silently absent there.

```python
workspace_limits = client.beta.organization.workspaces.rate_limits.list(workspace_id)
org_limits = client.beta.organization.rate_limits.list(model=..., group_type=...)
```